**How do I name a specific tool when I'm filtering which tool results `web_fetch` can take URLs from in Claude Managed Agents?**

Use a `BetaManagedAgentsWebFetchURLSourceToolReference` object. In the Claude Managed Agents beta API, a tool filter decides which tools' results contribute URLs that may be fetched, and its type can be "all", "none", "only" or "except". Each tool reference names one tool in an "only" or "except" list. The object has two fields: `type`, which must be "tool_reference", and `name`, a string holding the tool's name.

```json
{"type": "tool_reference", "name": "web_search"}
```

Because one reference names one tool, listing two tools takes two of these objects.